**Restoring a withdrawn wait tool**

A logistics agent tracks freight quotes that arrive late. Partway through a conversation, the app withdrew the wait tool with a `tool_removal` block, and the Claude Messages API now rejects requests with `must leave the wait tool available after its last message`.

Async tools need the wait tool available while `messages` hold a running or late result. The developer adds it back with a `tool_addition` block in a `system` message at the end of `messages`, after the last `user` message:

```json
{
  "role": "system",
  "content": [
    {
      "type": "tool_addition",
      "tool": { "type": "tool_reference", "name": "wait" }
    }
  ]
}
```

The reference names the wait tool's entry in `tools`, which must stay. On a message thread, the block goes in the continue request that sends the freight result. Without a thread, this `system` message stays in `messages` on later requests too.